**What arrives unasked and what must be requested in a Claude API stream**

A streamed request has defaults, and they do not all point the same way. Three of them shape what a TypeScript client sees.

Thinking itself can come unasked. On Opus 5+ and Sonnet 5+, a request with no `thinking` field runs with adaptive thinking, just as if it had carried `thinking: {type: "adaptive"}`.

Readable thinking text does not. The `display` field inside the `thinking` object controls it, and on Fable 5/5.1/5.2, Mythos 5/5.1/5.2, Opus 4.7+ and Sonnet 5+ the default is omitted, so the streamed thinking text is empty. The two defaults combine on a model such as Claude Opus 5.6: a bare request uses adaptive thinking and still yields no thinking text to print. The opt-in is one field:

```typescript
thinking: { type: "adaptive", display: "summarized" }
```

Progressive tool input is also an opt-in, made on each tool. The input that Claude writes for a tool call travels in `input_json_delta` events. Unless the tool has `eager_input_streaming: true`, the API holds back each input parameter in a buffer, and the events come in a single burst at the end.

For tools built with `betaZodTool`, the beta Zod helper in `@anthropic-ai/sdk`, the SDK version decides how to write the flag:

| SDK release | Form |
|---|---|
| Before 0.136.0 | `{ ...betaZodTool({...}), eager_input_streaming: true }` |
| 0.136.0 and later | `eager_input_streaming: true` among the options passed to `betaZodTool` |

The earlier form attaches the flag to the object that the helper returns, and the later form hands it to the helper directly.